**Q: Legal-clinic plugin, `/deadlines` skill. What flags does it take, and what happens with none?**

A: With no flag, `/deadlines` in Anthropic's claude-for-legal legal-clinic plugin runs `--report`. The argument hint is:

```
[--add | --report (default) | --update [id] | --complete [id] | --close [id] | --horizon=N]
```

`--report` is a cross-case rollup of overdue deadlines and those due in the next 3, 7 and 14 days, broken out by owner and by practice area, with unassigned deadlines flagged. `--add` logs a new deadline. `--update [id]` modifies fields and logs a dated note. `--complete [id]` marks a deadline done, and `--close [id]` closes one without completing it. `--horizon=N` expands the report, as in `/deadlines --report --horizon=30`. The skill tells Claude to confirm any write before committing it.